**Comparison: what the Kubernetes tier keeps and changes in the Agent SDK hosting cookbook**

The Claude Agent SDK hosting cookbook in anthropics/claude-cookbooks offers three tiers: local Docker (Tier 1), Modal (Tier 2) and Kubernetes (Tier 3).

**What stays the same.** Tier 3 uses the agent image that Tier 1 builds from `hosting/Dockerfile`. Clients also send the same request path and shape, `POST /sessions/{session_id}/messages` with a JSON `prompt`, although Tier 3 has a different base URL and requires a bearer token for the calling tenant.

**Where the agent runs.** The earlier tiers use a single container or a Modal sandbox. Tier 3 gives each session its own pod, and the cluster enforces what that pod can reach.

**What Tier 3 puts in front of the agent.** A FastAPI gateway calls the Kubernetes API to create agent pods on demand, sends `/sessions/{id}/messages` traffic to the right pod and cleans up pods whose sessions have gone idle. Since a pod needs 10–30 seconds for image pull and container boot, the gateway also keeps a configurable number of standby pods warm. A new session claims one instantly, and the pool refills in the background.

**What Tier 3 puts behind the agent.** API calls leave the pod through an egress proxy, which terminates TLS from the agent and re-encrypts the request to `api.anthropic.com`.

**Self-hosting against a managed option.** The Kubernetes guide addresses teams that need the agent on their own cluster because of a regulated environment, an existing platform or custom networking. For anyone who just wants a hosted agent without running infrastructure, it recommends Anthropic's managed option.